**Is there a way to get Claude to pull data off websites, like a scraping add-on?**

Apify is one option. It is listed as a connector in the Claude marketplace at claude.com/marketplace/plugins/apify-connector, and the page has an "Add to Claude" button. The listing describes its purpose as extracting data from any website with the thousands of scrapers, crawlers and automations on Apify Store. That breadth of coverage is the listing's own description of Apify, which it presents as a marketplace of tools for web scraping, crawling, data extraction and web automation.